**I assumed TRES Finance keeps every inventory lot visible for every transaction. Isn't that the default?**

No. According to the tres-cost-basis skill in the TRES Finance plugin for Claude Code, TRES by default trims old inventory lots to reduce storage. When you need the complete inventory queue visible for a specific transaction, full inventory saving is toggled with `setFullCostBasisInventoryConfiguration`, which takes `subTransactionId` and `enableFullInventory`:

```graphql
mutation SetFullCostBasisInventoryConfiguration(
  $subTransactionId: ID,
  $enableFullInventory: Boolean
) {
  setFullCostBasisInventoryConfiguration(
    subTransactionId: $subTransactionId,
    enableFullInventory: $enableFullInventory
  ) {
    success
  }
}
```

The call has a side effect: it deletes the affected asset's existing cost basis records and triggers a recalculation automatically.